# Questions and answers: routine upkeep for a Claude API key

These answers are written for a developer whose Claude API organization has standard rate limits.

**What billing setting should I configure in the Claude Console?**
Turn on auto-reload, found on the Billing page at platform.claude.com/settings/billing, and configure it. This is the recommendation for organizations with standard rate limits.

**What does auto-reload do?**
It lets you set a threshold. At that threshold, the account automatically charges the card on file and replenishes your usage credits.

**Can I simply set the limits high so that service never stops?**
Consider them carefully first. Continuous service is one purpose of auto-reload limits, but they are also a safeguard against unexpectedly high usage, which a leaked key or a mistake in your code can cause.

**My key has never leaked. Should I still replace it?**
Yes. Rotating a Claude API key means creating a new key and deactivating the old one, and it is meant to happen on a consistent schedule. The routine keeps the potential risk low in case a key is compromised at some point.

**How often should I rotate?**
Every 90 days is an example of a suitable schedule.

**How do I find out whether a key has slipped into my code?**
Check your source control repositories regularly for secrets that were committed by accident. Making secret scanning part of your development workflow helps you catch and prevent the exposure of Claude API keys and any other sensitive information in those repositories.